**Is there a Claude plugin that can look through my Linear and Notion? My team keeps things in both, and I'd love a way to find stuff and catch up on updates.**

Yes. The Claude marketplace on claude.com lists a plugin called Exporter.dev that covers both tools. Its listing describes the purpose in one line: "Search and read your Linear and Notion, and see what changed." That sentence names three things you can do with it. You can search across your Linear and Notion content, you can read what you find, and you can see what has changed. Finding material and catching up on updates both fall within what the Exporter.dev listing describes.